A legal operations manager is documenting how her team prepares board approvals that happen outside meetings. She needs to know the order of steps and what comes out at the end.

The written-consent skill in the corporate-legal plugin (anthropics/claude-for-legal) lays out the sequence. Claude identifies the action and classifies it as routine or review-flag, the category for major one-off actions. For a review-flag action, Claude shows an outside counsel warning and gets confirmation before proceeding. It then searches the consents repository for the closest precedent. If there is no repository, it uses the seed consents from `~/.claude/plugins/config/claude-for-legal/corporate-legal/CLAUDE.md`. Next it drafts the consent in house format with the precedent as its base.

Three items come out: the consent draft, a signatory checklist and review prompts.